A $25 spend ceiling on a Claude Managed Agents deployment (a configured instance of an agent, in beta) is written as the string `"2500"`, because the Claude API expresses the amount in cents. By the same rule, `"500"` stands for $5. The value sits beside a currency such as `"USD"` inside `max_list_cost`:

```json
{"type": "limit", "max_list_cost": {"amount": "2500", "currency": "USD"}}
```

In a deployment object, such as the one returned by Update Deployment, this structure is the value of `budget`.